**After I send a task to an agent on my own host, I just wait and check for output files. Can I watch what it's doing while it works?**

You can, through the session event stream. In Claude Managed Agents (beta), the session event stream lets you follow an agent's work in real time, and it applies to sessions on a self-hosted environment too, where tool calls execute on infrastructure you control.

Self-hosting moves the tool execution, while Anthropic keeps running the agent. Claude requests tool calls on Anthropic's side, your worker process runs each one locally and posts the result back. Inspecting a file on the worker host shows you an outcome afterward, whereas the event stream shows the work as it proceeds.